**Why the stuck session is missing from the list**

The agent behind a garden-planning app is waiting on a command, and Docker shows 10 sandbox containers. The developer hunts for the stuck conversation among them and can't find it.

That absence is expected on the development Docker Compose stack of self-hosted Claude Managed Agents. Each of the 10 workers runs one session's container at a time, and a session still waiting for a worker has no container yet. The list shows only the sessions that hold workers. Print their IDs in the terminal kept for `docker compose`:

```bash
docker ps --filter label=cma-server.sandbox --format '{{.Label "cma-server.session"}}'
```

Then, in the terminal where the `ant` CLI points at the server, archive every listed session that you don't use:

```bash
ant beta:sessions archive --session-id <session-id>
```

Leave alone any listed session that is still needed. The waiting tool call finishes when a worker takes its session.